# Briefing: Node versions and CI in the Anthropic TypeScript SDK ecosystem tests

**Subject.** The ecosystem tests of the Anthropic SDK for TypeScript are small projects under `ecosystem-tests/`. Any directory with a `project.json` is picked up by the runner. That file has the fields `description`, `steps` (argv arrays run in order after install), `packageManager` (`npm`, `pnpm`, `yarn` or `bun`, deciding the install command) and `requires`, along with the optional `minNodeVersion`, `perNodeVersion` and `knownFailure`. Three of these govern whether and how often a project runs.

**Fields that skip a project.** With `minNodeVersion`, the project is skipped on older Node versions. With `requires`, such as `["deno"]`, it is skipped when a listed binary is missing from `PATH`, except when the project was named on the command line.

**The field that repeats a project.** A project that sets `perNodeVersion` runs once per listed major when `--node-versions` is given, instead of once under the current `node`:

```sh
pnpm test:ecosystem --node-versions 20,22,24
```

The runner looks for each major in the install locations of actions/setup-node, nvm, fnm or volta. It also accepts `$ECOSYSTEM_NODE_<major>`, which names a bin directory.

**How CI divides the work.** The same field separates the suite into two groups. `--only node` keeps projects with `perNodeVersion`, and `--only non-node` keeps all others, so no project falls in both groups and none is left out. The workflow `.github/workflows/ecosystem-tests.yml` runs one `--only node` job per Node major and one `--only non-node` job.